**Q: Claude for Manufacturing: what happens when subtotals don't add up to the total?**

Nothing should be written from them until they do. Skills in Anthropic's Claude for Manufacturing plugin that report numbers emit a figures block, a code-produced table with one row per figure. The plugin's `shared/computed-figures.md` file requires a subtotal to reconcile to its total in the block itself. Its example: if 126 records matched, the exact and normalized rows add to 126, and each of those rows equals the sum of the classes it is made of. The file then says, "A block that does not add up is fixed before anything is written from it."